**I'm new to the Claude API. What settings make Claude Fable 5.2's between-tool-call notes readable, and what do I render afterward?**

Those notes are progress updates, delivered in `thinking` blocks, and the `thinking.display` setting decides whether they carry text. The default, `"omitted"`, leaves them empty. Two values expose them on Claude Fable 5.2:

- `"updates"` returns a short summary of each update. It is in beta and needs the `thinking-display-updates-2026-08-18` header.
- `"summarized"` returns the updates together with summarized reasoning.

After choosing one, have your client display the `thinking` blocks that appear between tool calls and contain text.